**An outage that looks like a bad login**

On-call engineer Ben restarts a C# tool server while the company's login service is unreachable. Users with perfectly good tokens are sent to sign in again, and the support queue fills with password questions.

The Model Context Protocol (MCP) server, built with the C# SDK and ASP.NET Core's JWT bearer authentication, has never managed to download the signing keys it needs to verify tokens. ASP.NET Core answers `401` in that state unless a handler intervenes, and a `401` makes a client sign the user in again.

An `OnAuthenticationFailed` handler in `AddJwtBearer` turns the case into a server error:

```csharp
options.Events = new JwtBearerEvents
{
    OnAuthenticationFailed = context => context.Options.ConfigurationManager!
        .GetConfigurationAsync(context.HttpContext.RequestAborted),
};
```

When the keys were never downloaded, this call throws and the client receives a `500`, so Ben's users are no longer told that their tokens are the problem.